**New to the Claude API here. My app has a switch that lets users turn web search on or off between messages. Does flipping it affect prompt caching?**

Yes. Toggling web search invalidates two parts of the prompt cache: the system cache and the messages cache. Turning citations on or off has the same effect.

The Claude API organizes its cache as a prefix in the order `tools` → `system` → `messages`, and invalidating one level also invalidates what follows it. These two toggles take effect at the system level, so the cached conversation is lost along with the cached system prompt. To keep those caches valid through a conversation, hold the web search and citations settings steady from one request to the next.